Once a higher Claude tier had passed a frontier-hard eval at medium effort, the remaining question in a measured migration was whether the mid tier could pass for less. A replay tries the mid tier's low-effort setting first, a run the real program skipped. Should that fail, medium effort on the mid tier comes next, and real data exists for it: a cost under the passing configuration's, with a score that failed badly. The search halts there. Moving down a tier after a pass and up in effort after a fail is the model × effort walk.